A graduate student on Linux hides a folder named `notes (draft?)` from a sandboxed script, ending the deny rule in `/**`, and re-opens one subfolder for reading. The files already in that subfolder stay unreadable.

In Anthropic Sandbox Runtime (srt), a `*` or `?` in a folder's name also matches itself as a pattern. So do a `[` or `]` without its partner, and brackets that spell no set. Inside `build*`, `notes (draft?)` or `[user-id]`, the pattern reading finds the path too, so a deny ending in `/**` is applied as a pattern. On Linux, every entry beneath the directory then keeps its own mask, and an `allowRead` beneath it opens only what is created later.

The srt README advises writing such a deny without the `/**`:

```json
{
  "filesystem": {
    "denyRead": ["/work/notes (draft?)"],
    "allowRead": ["/work/notes (draft?)/keep"]
  }
}
```